**Sublabels in Claude's sensitivity label blocking**

Claude's sensitivity label blocking, announced by Anthropic on November 18, 2026 as a public beta for Enterprise plans, treats each Microsoft Purview sublabel as a separate choice. A sublabel is a label that sits under a parent label. Blocking the parent doesn't block its sublabels, so an organization must pick every sublabel on its own for Claude to stop reading, on a best-effort basis, Microsoft 365 files and email that carry it.